**Questions and answers: Email Marketing for GoHighLevel**

*How many skills come with this plugin?*
MakeBox's Email Marketing for GoHighLevel plugin in the Claude marketplace includes seven skills, which are named tasks with their own descriptions. They are `write-email-campaign`, `improve-email-subject`, `manage-email-templates`, `schedule-email-campaign`, `check-email-results`, `compare-email-campaigns` and `more-gohighlevel-tools`.

*What is shown before a campaign goes out?*
The `schedule-email-campaign` skill first presents four things: the exact subject, the sender, the audience along with its size, and the date along with the time zone. After showing them, it schedules or sends the campaign in GoHighLevel.

*Can it help with subject lines that get cut off on a phone?*
That is part of the job of `improve-email-subject`. The skill works on both subject lines and preview texts, aiming to make them clear, honest and short, and to keep them from being cut off on a phone.

*What can be done with templates?*
Three operations belong to `manage-email-templates`. It lists the email templates in GoHighLevel, it saves an email as a new template, and it edits an existing template's text, subject or name.

*Does each MakeBox plugin for GoHighLevel need its own plan?*
The plugin's listing says that one MakeBox plan covers all the tools and all MakeBox plugins for GoHighLevel.